**Q: Why do `read_skill` and `read_resource` need `server`? Isn't a URI unique already?**

Not across servers. Two connected MCP servers may both serve `skill://refunds/SKILL.md`, so the URI alone does not say which one to ask. For that reason both tools sketched in SEP-2640 (MCP Skills Extension, created 2026-04-23), `read_skill` for loading a skill and `read_resource` for reading any MCP resource, take a `server` parameter that names the connected server alongside `uri`. The parameter is one disambiguation strategy among several, and the sketch is illustrative rather than normative. A host may instead rewrite URIs with a per-server prefix, scope them by session, or use any other approach suited to its architecture.